**Members of `Effort` in the Claude C# SDK**

`Effort` names the effort levels that a Claude API request can ask for from C#. The SDK offers these values:

- `Effort.Low`
- `Effort.Medium`
- `Effort.High`
- `Effort.Max`

A chosen member is assigned to the `Effort` property of an `OutputConfig` object, since the setting is nested there and is absent from the top level of the request. Selecting the medium level looks like this:

```csharp
OutputConfig = new OutputConfig { Effort = Effort.Medium },
```